In the logs of a podcast network's audio-cleanup agent, an engineer finds one shell command that ran straight through and another, minutes later, that stopped for approval. Both used `bash`, so he suspects a bug.

His agent uses the `auto` permission policy of Claude Managed Agents, set as `"permission_policy": {"type": "auto"}`. Under it the server makes a separate decision for every call rather than one per tool. Three things go into that evaluation: the tool, the input of this particular call, and the session content so far. Two calls to the same tool can therefore end differently.

Each call runs, is denied, or pauses for a `user.tool_confirmation` event, and the client cannot override a denial. The engineer's code should not predict outcomes from a tool's name. If he wants every shell command reviewed, he can give `bash` the `always_ask` policy instead.